`client.Beta.Messages.*` works with the types in `Anthropic.Models.Beta.Messages`, such as `BetaMessage` and `BetaTool*`. Its non-beta counterpart, `client.Messages.*`, works with the types in `Anthropic.Models.Messages`, such as `TextBlock` and `ToolUseBlock`. In the Anthropic C# SDK for the Claude API, each Messages path is paired with one namespace in this way, where `client` stands for the SDK client being called.

```csharp
// client.Beta.Messages.*  ->  Anthropic.Models.Beta.Messages
// client.Messages.*       ->  Anthropic.Models.Messages
```